**Decision Guide: Installing the learning-output-style Plugin**

These questions help in deciding whether to install Anthropic's learning-output-style plugin, which instructs Claude to ask the user for code at decision points and to explain implementation choices.

**Are the costs acceptable?** The plugin's README carries an explicit warning: "Do not install this plugin unless you are fine with incurring the token cost of this plugin's additional instructions and the interactive nature of learning mode." Both conditions apply. A user who objects to either the extra tokens or the requests for code should not install it.

**Will Claude hand over routine work?** Under the plugin's instructions it should not. Claude is to write boilerplate or repetitive code, configuration or setup code, simple CRUD (create, read, update, delete) operations, and obvious implementations with no meaningful choices directly, without asking for a contribution.

**Does a user of explanatory-output-style lose anything?** The learning plugin includes all functionality of the explanatory-output-style plugin and adds interactive learning features. That inclusion is how it differs from the original Learning output style, which was never shipped.

**What if it turns out not to fit?** The README lists three ways to manage the plugin:

- Disabling it keeps the code installed on the device.
- Uninstalling it removes the code from the device.
- Updating it means creating a local copy to personalize. The README suggests asking Claude to read https://docs.claude.com/en/docs/claude-code/plugins.md and set it up.